**Design note: choosing block sizes for a bike-repair manual cited through Claude search results**

Our support assistant answers from a repair manual, and each answer shows the quoted passage in a tooltip. We send manual pages to `claude-opus-5-6` through the Claude Messages API as `search_result` content blocks, each holding a `source`, a `title` and a `content` array of text blocks, with `"citations": {"enabled": true}`. The open question was how much text to put in each block.

The smallest thing `claude-opus-5-6` can cite from a search result is one whole text block. It never points at a substring. If a page travels as one block, every citation to it returns the full page, even when the answer used a single sentence.

We therefore split each page so that one block covers one topic:

```json
{
  "type": "search_result",
  "source": "kb://manual-brakes",
  "title": "Brake Maintenance",
  "content": [
    {"type": "text", "text": "Inspect the pads every month."},
    {"type": "text", "text": "Replace pads when the groove disappears."},
    {"type": "text", "text": "Test both levers before riding."}
  ],
  "citations": {"enabled": true}
}
```

A citation marks its range with `start_block_index`, the 0-based position of the first cited block, and `end_block_index`, which is exclusive and always the larger number. The replacement rule alone is the range 1 to 2. The last two blocks together are 1 to 3.

The tooltip needs no lookup, because `cited_text` already holds the text of `content[start_block_index:end_block_index]` joined together. That field is not counted toward output tokens, so our reason for splitting is the precision of the quote and the reader's time. A long `cited_text` does not raise the output token count.